**Q: On which platforms can an admin block Claude's MCP connector for the whole organization, and how far does the block reach?**

Three platforms offer the organization setting **Allow access to the MCP connector**:

- Claude API
- Claude Platform on AWS
- Claude Models on Google Cloud (Anthropic managed)

Microsoft Foundry is missing from that list, even though the MCP connector itself is available there in beta.

As for reach, the setting governs only the MCP connector, the beta feature that connects Claude to remote Model Context Protocol (MCP) servers without a separate MCP client. An MCP client that a developer runs, such as a Python process talking to a local stdio server, is not affected and keeps working whether the setting is on or off.